**Q: For happy reviews, can I just paste "Thanks for the 5 stars!" each time? I'm wondering what Anthropic's Small Business plugin would draft.**

The plugin's review-reputation skill advises against the pasted line. It says that a copy-pasted "Thanks for the 5 stars!" under fourteen reviews in a row tells every reader the responses are automated. For a positive review it wants a reply that is short, specific, and clearly written by a person, thanking the customer for the thing they actually mentioned. Its good example reads: "Thanks Dana. Marcus said the crawlspace was a tight one — glad it's running right. Give us a shout when it's time for the fall check. — Ray"